**The self-hosted Claude Managed Agents quickstart, from start to finish**

The self-hosted Claude Managed Agents quickstart uses Docker Compose to bring up three things on a single machine: the server, its PostgreSQL database, and a set of workers. Each session gets a sandbox container of its own from those workers. With the stack running, the developer chats with an agent from the terminal and confirms that the agent's tool calls ran in a sandbox container. The same session can then be opened in the console on that server. This setup is intended for development, not production.